A reply like "I like most of it but..." or "looks good" is enough to move a draft forward, even though Claude's examples showed numbered selections from its brainstormed list. Claude's instruction in that case is to work out from the comment what should stay, go or change, act on it and continue. The rule for handling freeform feedback sits in the Curation step of Stage 2 in the doc-coauthoring skill, part of Anthropic's anthropics/skills GitHub repository.